**Planning a bulk import of hosts and credentials into a Claude Tag Bundle**

An administrator has a spreadsheet of hosts to allow and several credentials to load into one Bundle through the Claude Tag API, which is in beta and open only to Claude Enterprise organizations. These steps prepare the import for the errors that large loads tend to meet.

1. **Remove duplicates before sending.** Two domain entries are duplicates when their `match` and `action` are the same, however the lists inside `match` are ordered. In SDK code, look for `Match` and `Action` in C# and Go, and for `request_match` in place of `match` in Rust.

2. **Count an existing entry as done.** If adding a row returns `domain_already_exists`, the Bundle already has an entry with that effect. Mark the row complete and continue with the existing entry.

3. **Tell the two capacity errors apart.** Both carry status `400`, so read the code. `domain_limit_exceeded` says "the bundle holds as many Bundle Domains as it can", where Bundle Domains are domain entries. `credential_limit_exceeded` says "the bundle holds as many credentials as it can".

4. **Choose a way to make room.** Deleting an item of the same kind first works in both cases. The alternatives differ:
   - For credentials, put the new one in another Bundle.
   - For domain entries, add the host to an entry that already exists, provided that its action, ports, methods, and paths are the ones you want for that host.

Suppose that the import stops at the domain limit on a row that allows one more host. If an allow entry already has the same ports, methods, and paths, updating it to include the host finishes the row without a deletion.